WG Leads, the leaders of a Model Context Protocol (MCP) Working Group, hold autonomous authority over three decision types in the example authority table of SEP-2149 (created 2025-01-15, Final status). They decide meeting logistics and scheduling. They prioritize proposals within the WG. They also handle triage and closure of in-scope SEPs, with the condition that the rationale is documented. The table is an example, and each Working Group defines its actual decision authority in its own charter.